**Isn't it pointless to put pixel values in a design prompt? In my experience models treat them as loose suggestions.**

Claude Sonnet 5 follows explicit design specs precisely, so exact values are worth writing, and a detailed brief replaces its default look. A landing-page brief for a supplement brand can pin down details like these:

```text
Use 4px corner radius consistently across cards, buttons, inputs, and media frames.
Buttons: subtle hover changes using transition: all 160ms ease out.
Write the sub texts in Alumni Sans SC.
Structure: hero section, then a benefit grid, then an ingredients section, and finally a cta.
Color palette should stay within this range:
#E9ECEC, #C9D2D4, #8C9A9E, #44545B, #11171B.
```

Each line fixes one decision for Claude Sonnet 5: the radius, the hover timing, a named font, the order of page sections, and a five-color hex palette.